**Reason first, then call my tool: which `tool_choice` on Claude Haiku 5.5?**

*I want the model to weigh the order details before it calls my refund tool. Would `any` work better than naming the tool?*

Neither gives you that. On Claude Haiku 5.5, a forced tool call skips thinking, and both `any` and a named tool count as forced. In either case the response starts with the tool call. To let the model think before acting, set:

```json
"tool_choice": { "type": "auto" }
```

Then state in the prompt when the tool should be used, for example, "Call the refund tool once you have checked the order against the return policy." The prompt now carries the instruction that the forced setting used to enforce.